**Python example for telling Claude to drop mismatched thinking instead of erroring?**

With the Python SDK, call the beta Messages endpoint and nest the setting under `block_binding`. It tells the Claude API to drop thinking blocks that fail the prefix check, meaning blocks whose preceding `system`, `tools`, or messages changed.

```python
client = anthropic.Anthropic()

response = client.beta.messages.create(
    model="claude-opus-5-6",
    max_tokens=16000,
    thinking={
        "type": "adaptive",
        "block_binding": {"prefix_mismatch_behavior": "drop_block"},
    },
    messages=[{"role": "user", "content": "What is the greatest common divisor of 1071 and 462?"}],
    betas=["thinking-binding-controls-2026-08-01"],
)

print(len(response.input_transformations or []))
```

The beta header adds both the setting and the response's `input_transformations` array. This request to Claude Opus 5.6 is a first turn with no thinking to send back, so the array comes back empty.